List Effective Spend Limits is a Claude API endpoint, called as `GET /v1/organizations/spend_limits/effective`. It reports two things for each member of an organization: the effective spend limit and the amount spent so far in the current period. Only Claude Enterprise organizations can use it; Claude Console organizations are not supported.

```bash
curl https://api.anthropic.com/v1/organizations/spend_limits/effective \
    -H 'anthropic-version: 2026-10-21' \
    -H "Authorization: Bearer $ANTHROPIC_API_KEY"
```